First paragraph, then a chart, then the rest of the text: three headings follow this order in reports from the initiating-coverage skill in Anthropic's financial-services repository. Products & Services uses the product portfolio chart there, Industry Overview the market size evolution chart, and Competitive Landscape the competitive positioning chart. The latter two add a second image after their remaining paragraphs, showing industry trends and market share respectively. This layout belongs to the report's Company 101 background pages.